**`EnvironmentWorker` or `ant`: the memory-capable workers**

`EnvironmentWorker` ships in the Python, TypeScript, and Go SDKs and is one of two workers able to mount memory stores for Claude Managed Agents sessions in self-hosted sandboxes (beta). The other is the `ant` CLI, which qualifies from version 1.33.0 onward. Mounting here means downloading each attached store into the sandbox and syncing the agent's edits back to it. Using one of these two workers is a requirement for memory stores on a self-hosted environment.